The symbol c* stands for the cost of the incumbent in an eval-driven search that lowers a Claude app's cost at equal-or-better quality. That search runs over a grid in which each cell pairs one Claude model tier with one effort level. The incumbent is the cell most recently promoted after clearing the quality floor, the minimum eval score that a candidate must reach. Once c* exists, the search probes a cell only if that cell's projected cost comes in under c*.